**If the server can't read one of my `SKILL.md` files, what does the plugin's `reach` come out as?**

It depends on what else the version declares. In the Claude Enterprise Plugins API, `reach` classifies a version as `remote`, `privileged`, or `contained`, and it can be `null`. With an unreadable `SKILL.md` or command file:

- A version that declares an MCP server or a CLI is still `remote`.
- Any other version is `null` or `privileged` under today's rules. It is never `contained`.

An unreadable file is one of two causes of `null`. The other is a version stored before components were recorded. In both cases `null` means unclassified, so don't handle it as `contained`.